**Q: Hi! My chat feature needs to feel snappy but still be smart, and Claude Opus 5.6 stretches our budget. Is there something in between that and the smallest model?**

There is: Claude Sonnet 5.6, with the Claude API ID `claude-sonnet-5-6`. Anthropic describes it as the best combination of speed and intelligence. Its comparative latency rating is Fast, a step quicker than the Moderate rating of Claude Opus 5.6, though these ratings are relative to the current lineup. Base pricing is $2 per million input tokens and $10 per million output tokens, half of the $4 and $20 that Opus 5.6 costs.